**Questions developers ask about feeding long documents to Claude**

The answers below hold for current Claude models, a group that includes Claude 4.6 and later models and Claude Haiku 4.5.

*At what size does prompt structure need special care?*
The threshold is large documents or data-rich inputs of 20k+ tokens. From that size on, three techniques apply: move the long material to the top of the prompt, wrap every document and its metadata in XML tags, and have Claude quote the relevant passages before it carries out the task.

*Should my question go before or after the documents?*
It goes after them. The documents sit above the query, the instructions and any examples, and this order improves performance across all models. In tests, a query at the end improved response quality by up to 30 percent, especially on complex inputs built from several documents.

*How do I keep several files apart?*
Put them inside one `<documents>` tag and give each file a numbered `<document>` element. A `<source>` subtag names the file, further subtags can hold other metadata, and `<document_content>` carries the text.

```xml
<documents>
  <document index="1">
    <source>annual_report_2023.pdf</source>
    <document_content>
      {{ANNUAL_REPORT}}
    </document_content>
  </document>
  <document index="2">
    <source>competitor_analysis_q2.xlsx</source>
    <document_content>
      {{COMPETITOR_ANALYSIS}}
    </document_content>
  </document>
</documents>

Analyze the annual report and competitor analysis. Identify strategic advantages and recommend Q3 focus areas.
```

The request begins only after the closing `</documents>` tag.

*Most of my document has nothing to do with the question. What helps?*
Ask for quotes first. When Claude pulls out the relevant passages before doing the work, it concentrates on the content that matters and can ignore the remainder of the document.